The in-house helper at a game studio knows how to file bugs, trigger builds, look up assets and book playtest rooms, and it holds a long how-to for each job. All of it rides along on every Claude API request, even when an artist only asks where a texture lives.

Two features postpone that reading. Tool search keeps deferred tool definitions out of the model's context until Claude loads the ones it needs. Skills do the same for instructions, so the build how-to stays out until it is called for. Both reduce the uncached input that lengthens time to first token, the wait before output begins.

Deferring has a price: it can add a call, and the model may spend turns fetching what it previously read inline. The studio should compare versions on an eval and roll out the change between conversations, since it edits `system` or `tools`.